`cost_optimization/assets/policy_manual.md` is a sample file in claude-cookbooks, Anthropic's GitHub repository of code and guides for building with Claude. It is written as an internal auto claims adjudication manual for Acme Insurance, a made-up company, and carries the document ID CLM-ADJ-2024.3 with an effective date of January 1, 2024. The thresholds, dollar caps, deadlines and codes that fill it are sample data. None of them should be read as real insurance rules.